**Alternatives to a prefill, sorted by goal**

The alternatives to a prefill in the Claude Messages API share a first step: remove the closing `assistant` text so that `messages` ends with a `user` message. They are needed on every model other than Claude 4.5 and earlier ones, since those other models reject prefills with a 400 error. The second step depends on the goal:

* **JSON that follows a schema:** use structured outputs.
* **Any other output format:** describe it in the system prompt, the request's `system` field.
* **No preamble:** ask in the system prompt for a direct answer.

System prompt instructions don't guarantee the opening, so check the text in code.